Two kinds of key mistake have different costs in the Compliance API. If the key is valid but missing the scope an endpoint requires, the 403 comes after one unit of quota has been spent, on every endpoint except Security posture. If the request cannot authenticate at all, nothing is spent. That second group includes sending no key, sending one the API does not recognize, and using a Claude API key in place of a Compliance Access Key or Admin API key. The dividing line is the rate limiter, which failed authentication never reaches.